**`/plugin enable`, `disable`, `uninstall` and `configure` in Claude Code**

These commands act on one plugin in an interactive Claude Code terminal session:

```text
/plugin enable <plugin>
/plugin disable <plugin>
/plugin uninstall <plugin>
/plugin configure <plugin>
```

`enable` and `disable` open the plugin on the **Installed** or **Built-in** tab and switch it on or off. `uninstall` opens the **Installed** tab at the plugin and uninstalls it. `configure` (alias `config`) opens the plugin's `userConfig` dialog, or reports that the plugin declares none. Using `disable`, `uninstall`, or `configure` on a plugin that isn't built in or on the **Installed** tab shows a message ending in `installed in this project`.